**I've verified and prepared the new MCP tunnel release. We have one install on Kubernetes and one on a lone Docker Compose host. Anything to watch when I apply it?**

Each Claude Enterprise MCP tunnel install has its own point to watch. On Kubernetes, apply the change with the new release's Helm chart version and digest, and write both down, since later changes to the install need them. For the single Docker Compose host, use the procedure that applies the change with no gap if you want the host to keep serving during the upgrade. Otherwise the ordinary procedure for applying a change is the one to follow. Finish by testing the tunnel with a tool call.